"The move" is the first required part of a reschedule proposal in the daily-production-report skill of Anthropic's Claude for Manufacturing plugin. It must say which job moves, from where and to where, and it must state the changeover involved, meaning what the receiving cell was running before and what switching it costs. The skill's reference file holds that "A move that reads as free because nobody named the changeover is not a checked move." Where that cost genuinely can't be estimated, the proposal says so explicitly instead of silently dropping it.